**Q: We script everything, so I'd rather skip the Connect storage dialog. Which method in Anthropic's Python SDK tells Anthropic about our planned Cloud Storage bucket?**

Use `client.beta.organization.external_storage.create`, the Admin API call that registers a bucket for customer-owned storage in Enterprise Frontier Safeguards (beta). It takes a display name and a `provider_config` describing the Google Cloud bucket:

```python
client = anthropic.Anthropic()

storage = client.beta.organization.external_storage.create(
    display_name="Claude retention",
    provider_config={
        "type": "gcp",
        "project_number": "123456789012",
        "bucket_name": "acme-claude-retention",
        "region": "us-east5",
    },
)

print(f"id: {storage.id}")
print(f"status: {storage.status.type}")
```

Substitute your own project number, a new bucket name and a supported region. The result is an External Storage, Anthropic's record of the bucket. Save `storage.id` for the later steps, and read the record's state from `storage.status.type`. The call builds nothing in Google Cloud, and you still download the Terraform file from the Claude Console.